Clients in regulated industries such as financial services stop asking whether they can trust the model and start asking how to use a technology already within their security boundary, according to Hyosup Bae, Director and Head of Build Center at LG CNS. The shift happens because Claude runs within AWS security configurations those enterprise customers set up beforehand. LG CNS gets this arrangement by accessing Claude through Amazon Bedrock.